**Spending less on routine chores**

Every Friday, Rafael asks Claude Code to tidy changelog entries for his open-source plugin. The results are fine, but he suspects such a plain job should not need many turns, tool calls or document reads, and he would like it to use less of his allowance.

Lowering the effort level fits here. Effort tells the model how many resources to spend, and tasks known to be simple are the ones to adjust down. Because Rafael has already run this type of task at the default, he has a baseline. He tries the same kind of task one level lower and checks whether the quality differs. If it does not, he drops another level, continuing one step at a time until he notices a change.

He can move between levels with the `/effort` slider, or launch a single run with a flag such as `claude --effort low`.